**How to load a report into a vector store for RAG (Python)**

This procedure covers the first three steps of the RAG (Retrieval-Augmented Generation) flow in the Claude Academy course "Claude with Amazon Bedrock". It turns a Markdown report into a searchable vector database. The code relies on two helper functions, `chunk_by_section` and `generate_embedding`, and on `VectorIndex`, a custom class that the course uses to build its vector database from scratch. `VectorIndex` stores embeddings with `add_vector` and runs similarity searches with `search`.

**1. Read the document and split it by section.** Section-based chunking produces logical pieces of the report, and each piece can be processed independently of the others.

```python
with open("./report.md", "r") as f:
    text = f.read()

chunks = chunk_by_section(text)
```

**2. Embed every chunk.** An embedding is a numerical vector representation of text. A list comprehension produces one for each chunk. Expect a wait here, because the line makes multiple API calls.

```python
embeddings = [generate_embedding(chunk) for chunk in chunks]
```

**3. Create the store and fill it.** The `zip` call pairs each embedding with the chunk that it came from. Pass the embedding as the first argument of `add_vector`, and pass a metadata dictionary that holds the chunk's text under the `"content"` key as the second.

```python
store = VectorIndex()

for embedding, chunk in zip(embeddings, chunks):
    store.add_vector(embedding, {"content": chunk})
```

After the loop finishes, `store` holds a vector and the matching source text for every section of `report.md`. The two remaining steps of the flow embed the user's question and search this store.